**What should I collect from my OAuth flow before saving a credential for an MCP server in Claude Managed Agents?**

An OAuth credential in a vault (the Managed Agents store for MCP server credentials) is described by an `auth` object with five top-level keys:

- `type`, set to `mcp_oauth`
- `mcp_server_url`, the server's address, such as `https://mcp.slack.com/mcp`
- `access_token`, the token that your flow returned
- `expires_at`, a timestamp such as `2026-04-15T00:00:00Z`
- `refresh`, a nested block with the token refresh settings

In the Anthropic PHP SDK, this array is the `auth` argument of `$client->beta->vaults->credentials->create`:

```php
$auth = [
    'type' => 'mcp_oauth',
    'mcp_server_url' => 'https://mcp.slack.com/mcp',
    'access_token' => 'xoxp-...',
    'expires_at' => '2026-04-15T00:00:00Z',
    'refresh' => [
        'token_endpoint' => 'https://slack.com/api/oauth.v2.access',
        'client_id' => '1234567890.0987654321',
        'scope' => 'channels:read chat:write',
        'refresh_token' => 'xoxe-1-...',
        'token_endpoint_auth' => [
            'type' => 'client_secret_post',
            'client_secret' => 'abc123...',
        ],
    ],
];
```